A support script that Elias wrote for his publishing company's Macs gathers Claude Desktop logs when someone files a ticket. After an update to the third-party (3P) deployment, the bundles no longer contained recent Cowork workspace logs, although the script still copied `~/Library/Logs/Claude` without errors.

The files had moved. In 3P deployments, Claude Desktop v2.110.0 (2026-09-15) changed the Cowork workspace's log files and other native log files on macOS to be written to `~/Library/Logs/Claude-3p` instead of `~/Library/Logs/Claude`. The new folder is where the rest of the deployment's logs are kept, so they now sit together. Elias needs to point his script at `~/Library/Logs/Claude-3p` for Macs on that version. The change was reported for macOS and for 3P deployments.